**Work that picks up again after a restart**

Elin, a grant writer, quit Claude in the evening while it was halfway through a long job she no longer wanted. The next morning the app opened and the job was moving again before she touched anything.

In Claude Desktop on third-party (3P) 19.39161.0 or later, work that a quit or an update interrupted in the last 24 hours can continue when the app next starts, even with nobody at the device. This applies to a run of a scheduled task (a prompt saved with a schedule), to a task that a user starts in the Claude tab, and to a local Code session.

Quitting is therefore not a way to cancel. To keep a run, task, or session from continuing, Elin clicks **Stop** in it before she quits.